`kubectl -n <namespace> delete secret <name>` removes an environment's Secret so that self-hosted Claude Managed Agents on Kubernetes can issue a new environment key. Use it only when the log of the environment Job, which checks environment keys against the database, says `Secret {namespace}/{name} records key {key}`, and take the namespace and name from that message. The server's next `helm upgrade` recreates the Secret. Any other error in the log means that the Secret stays and you fix that error.